**A colleague says the agent's shell commands hit my laptop directly**

*We run self-hosted Claude Managed Agents on the Docker Compose development stack. My colleague insists the bash tool is just my own shell. Is there a quick test that settles it?*

There is, and it takes one message. Open the session's chat with the `ant` CLI and send:

```text
Run `hostname` with the bash tool and tell me the output.
```

The reply is a name that begins with `cma-sandbox-`. That name belongs to the sandbox container that executed the command, so the tool ran there and not in your machine's shell. The stack's workers give each session a sandbox container of its own. Those containers still run on the Docker host, so choose a machine that holds nothing you need to protect.